`azure-prod-tenant` is the example name of an Anthropic federation issuer set up for v2.0 Microsoft Entra tokens from Azure managed identities, which workloads exchange for Claude API access tokens:

```json
{
  "name": "azure-prod-tenant",
  "issuer_url": "https://login.microsoftonline.com/<TENANT_ID>/v2.0",
  "jwks": { "type": "discovery" },
  "max_jwt_lifetime_seconds": 86400
}
```

`issuer_url` contains your Entra tenant ID and has to equal the token's `iss` claim. `jwks` selects discovery mode. The value `86400` admits managed identity tokens, which can last up to 24 hours, though it also keeps a leaked token exchangeable for longer.